**A `403`, `421` or `400` that isn't about scopes**

Not every rejection from a protected Model Context Protocol (MCP) server concerns the token. A `403` on every token, with no `insufficient_scope` error in the response, can come from a request header being turned away. A `421` from a server built on the MCP Python SDK, or a `400` from one built on ASP.NET Core, is how those stacks answer a refused `Host`. The headers to review against the server's accepted values are `Host` and `Origin`.